# Asking Zoom versus being told: list requests and webhooks compared

The meeting-lifecycle example in the partner-built Zoom plugin for Claude (anthropics/knowledge-work-plugins) shows two ways an application learns about meetings. It can request a list through the REST API, or it can receive webhook events.

| | List request | Webhook |
|---|---|---|
| Direction | The app sends a GET | The app's endpoint receives a POST |
| Scope | One user's meetings of a chosen type | One event, such as `meeting.started` |
| Where shown | A curl call and a Node.js function | A sample payload and handler, with the full implementation in `webhook-server.md` |

**The list request.** The example's call goes to the `me` user and authenticates with a Bearer token:

```bash
curl "https://api.zoom.us/v2/users/me/meetings?type=scheduled&page_size=30" \
  -H "Authorization: Bearer ACCESS_TOKEN"
```

Changing `type` changes the answer. According to the example, `live` returns currently active meetings, `upcoming` returns those within the next 30 days, and `scheduled` returns future meetings.

**The webhook.** For real-time lifecycle events, the example says to set up webhooks and sends readers to its Webhook Server Example. Its sample `meeting.started` message has `event`, `event_ts` and `payload` at the top level. The `payload` carries `account_id` plus an `object` holding the meeting's `id`, `uuid`, `host_id`, `topic`, `type`, `start_time`, `duration` and `timezone`.

**The same question, two routes.** To find out whether a meeting is running, an app could request `type=live` and look for it in the results, or it could act on the `meeting.started` event when it arrives. The name `type` means different things in the two routes: in the list query it is a word such as `scheduled`, while in the sample payload it is the meeting type, where `2` denotes a scheduled meeting.